**Can I finally separate organization-wide API keys from default-workspace keys?** On `2023-06-01` our key inventory lumps them together, since both show `workspace_id: null`.

Yes, with Claude Admin API version `2026-10-21`. The `workspace_id` field on API keys is removed, and `scope` replaces it with distinct values for the two cases. A key scoped to any workspace, the default workspace included, has that workspace's real ID in `scope.workspace_id`. A key scoped to the organization has this `scope`, with no `workspace_id` in it:

```json
{"type": "organization"}
```

To recognize default-workspace keys specifically, compare `scope.workspace_id` with your Default Workspace's ID. You get that ID by calling List Workspaces with `include_default=true` and taking the workspace named `"Default"`.